**A failed conversation check that does not remove the block**

A thinking block (`thinking` or `redacted_thinking`) can fail the beta Messages API's conversation check and still reach the model. The failure happens when the turns before the block no longer match the conversation that produced it, or when a model requires a record of that conversation and the block carries none. If the check is unenforced for this request, the block stays in the prompt. Requests sent with the `thinking-binding-controls-2026-08-01` beta header see this in `input_transformations`, currently always with reason `prefix_binding_mismatch`, under the type `thinking_mismatch_allowed`.

```json
{"type": "thinking_mismatch_allowed", "path": "messages.1.content.1", "reason": "prefix_binding_mismatch"}
```